**Code review: an SDK upgrade with an extra body field**

*Pull request: move the service to API version `2026-10-21` on the Anthropic Go SDK. A sketch with invented `Foo` types shows how an undocumented field will be sent.*

```go
import (
	"github.com/anthropics/anthropic-sdk-go/v2"
	"github.com/anthropics/anthropic-sdk-go/v2/option"
)
```

```go
params := FooNewParams{
	ID: "id_xxxx",
	Data: FooNewParamsData{
		FirstName: anthropic.String("John"),
	},
}
client.Foo.New(context.Background(), params, option.WithJSONSet("data.last_name", "Doe"))
```

**On the imports.** The `/v2` path is correct. Release 2.0.0 is the earliest that uses `2026-10-21`, and `github.com/anthropics/anthropic-sdk-go/v2` is its module path. Upgrading the major version is also the right mechanism, because that is how this SDK moves to a new Claude API version. All Claude API requests use an API version, and ours will use the one that was current when this major version was released.

**On the option.** The string `data.last_name` is an sjson path, following the syntax of github.com/tidwall/sjson. It sets `last_name` within the nested `data` object, so the struct can stay typed while one extra field is added to the body.

**On the PR description.** It says that future minor releases can never break us, which overstates the policy. The SDK generally follows SemVer, yet a minor version may include incompatible changes of two kinds: those to internals that are technically public though not meant or documented for external use, and those unlikely to affect the vast majority of users in practice. Please reword that sentence.